Priya builds a Rails tool for a museum's research staff. Curators want Claude to read scanned catalogues and photographs that already sit at web addresses, and to show which passage supports each answer. Priya also wants to measure a request's size, which she currently guesses from character counts.

Four additions in one release of the Anthropic Ruby SDK (anthropic-sdk-ruby) match these needs. Version 0.1.0-alpha.1, released on 2025-04-08, added:

- PDF support, for the catalogues.
- URL source blocks for images and PDFs, which point to a file by its URL.
- Citations, for tying answers to passages.
- Message token counting, which replaces her character-based estimate with a count of tokens.

All four arrived in that alpha release, so her Ruby code can use the SDK for them instead of custom workarounds.